Personalized training plans are due in runners' inboxes at 7 a.m. every Monday. The developer of this fitness app generates them in one discounted bulk job and wonders whether starting it at 6 a.m. leaves enough room.

It usually would, but the schedule should not depend on it. The Message Batches API on Claude Platform, which handles Messages API requests asynchronously at 50% of standard prices, completes most batches within 1 hour. "Most" is the operative word: the maximum processing time is 24 hours. A job with a firm delivery time should be planned around the upper bound, so the developer submits the batch by 7 a.m. on Sunday. The sending step then waits until the batch's `processing_status` reads `"ended"`, which the Python SDK reports through `client.messages.batches.retrieve(message_batch.id)`.